**Worked example: finding where a Claude Tag channel's instructions come from**

An administrator wants to know which settings levels add text to the instructions in one Slack channel set up for Claude Tag. The Anthropic Terraform provider, which is in public beta, answers this through the `anthropic_beta_claude_tag_slack_channel` data source. The configuration looks the channel up by Slack's identifiers and sets `include_inherited`, so that the levels above the channel are taken into account.

```hcl
data "anthropic_beta_claude_tag_slack_channel" "example" {
  find_one_by = {
    slack_workspace_id = "T0123ABCD"
    slack_channel_id   = "C0456EFGH"
  }
  include_inherited = true
}

output "instruction_sources" {
  value = data.anthropic_beta_claude_tag_slack_channel.example.sources.instructions
}
```

The output is a list with one entry for every level that contributes text to `instructions`. It is read from the top, since the broadest level comes first and the order matches the order in which the text is joined. An empty list means that no level contributes. Every entry has six read-only nested attributes: `default`, `slack_channel`, `slack_default`, `slack_grid_channel`, `slack_parent_channel` and `slack_workspace`.

Two of them reuse field names from the lookup with different meanings. Inside `slack_workspace`, the single string `slack_workspace_id` is the workspace's identifier and starts with `slws_`, whereas `find_one_by.slack_workspace_id` takes Slack's identifier. Inside `slack_channel`, the single string `slack_channel_id` is the channel's identifier and starts with `slch_`, whereas `find_one_by.slack_channel_id` takes Slack's identifier for the channel. The `slack_workspace` level has the same shape under `sources.environment_id` and `sources.guest_policy`.